**An overnight analysis job that thinks for 40,000 tokens per item**

Picture a job that sends Claude hard problems, each needing around 40,000 tokens of thinking. Response times grow when Claude thinks, and a request of this size is past the point, about 32,000 thinking tokens, where timeouts and connection limits become a risk on the Claude API. The recommended way to run such requests is batch processing.